An enterprise that wants Claude running inside its own data center, without building and operating the AI infrastructure itself, can use a dedicated deployment that AWS builds and runs on the enterprise's premises. Anthropic announced that this option is now available and calls it Claude via AWS AI Factories. It gives the enterprise access to Claude's family of models on site.